Lucía starts her prompt-testing script for the first time, and the terminal shows nothing for ten seconds, then twenty. She picked Claude Haiku and assumed the run would be nearly instant, so she reaches for the interrupt key, suspecting the script has hung.

The wait is expected. Her script is the simple Python evaluation pipeline from the Claude Academy course "Building with the Claude API", in which this line sends every test case in the dataset through Claude and collects the results:

```python
results = run_eval(dataset)
```

Processing a full dataset this way takes some time, and even with Claude Haiku it can take around 30 seconds. Lucía should let the run finish and then look at `results`. The course treats performance optimization as a later refinement on top of this basic pipeline.